Showing that a resumed Claude Agent SDK review really drew on its earlier pass takes three checks in the Claude Cookbook's Python repository reviewer. The code compares the session ids of both runs, tests whether the second reply named the first review's id, and intersects the recalled finding ids with the original ones:

```python
matched = sorted(set(recalled_ids) & set(prior_ids))
echoed = second.payload.get("previous_review_id") == FIRST_REVIEW_ID
```

The results print as `same_session`, `prior_review_id_echoed` and `recalled_findings`, the last as a fraction such as 2/2. All three appear on one line that starts with the marker `RESUME-LINK`.